A finance partner at an online education company is forecasting next year's spend on an internal curriculum assistant built with Claude. She has an empty line for the new safeguards and doesn't know which invoice it will land on.

Anthropic doesn't charge for Enterprise Frontier Safeguards (EFS), which is in beta on Claude Platform. The costs appear on the bill from the cloud provider that hosts the company's bucket, either Amazon S3 or Google Cloud Storage. That provider bills for storage, reads, writes and key operations, plus any network transfer that applies. Transfer deserves its own estimate, because Anthropic reads from and writes to the bucket from its own regions, and that can affect what the company pays for network transfer.